# Design note: an internal edit screen for Claude API keys

**Goal.** Give an operations team one screen for editing an organization's existing API keys through the Claude API's Update API Key endpoint, `POST /v1/organizations/api_keys/{api_key_id}`.

**Editable controls.** The screen has two inputs because the endpoint's body has two parameters, `name` and `status`. Both are optional, so the screen sends only what the operator changed: a rename, a status change, or the two together. The status input is a fixed list of `"active"`, `"archived"` and `"inactive"`, which are the string values the parameter accepts besides null.

**Display-only details.** The returned `APIKey` object holds more than the request can set, and the screen shows those fields without inputs. Following the example response, it renders:

- `created_by`, with an `id` prefixed `user_` and `type` equal to `"user"`
- `key_type`, which is `"user"` in the example
- `principal`, with `type` equal to `"user_actor"` and a `user_id`
- `scope`, with `type` equal to `"workspace"` and a `workspace_id` prefixed `wrkspc_`

None of these is a body parameter of Update API Key, so this endpoint offers no input for changing a key's scope or principal.

**Failure display.** When a save fails, the screen prints the HTTP status and the value of `error.details.error_code` from the body. Status 400 can come with `org_api_key_limit_exceeded` or with `workspace_api_key_limit_exceeded`, and the screen shows the exact code so that the operator can tell the two apart. A generic banner covers the general HTTP errors that every Claude API method can return.